**We have a few mailboxes connected to Apollo. When I load leads with the sequence-load skill, which one do the emails go out from?**

With several mailboxes linked, you get asked. The `sequence-load` skill, part of the Apollo plugin for Claude Code and Cowork, lists your linked email accounts using `mcp__claude_ai_Apollo_MCP__apollo_email_accounts_index`. If it finds multiple accounts, it has Claude show them and ask which one to send from. If only one account is linked, that account is used automatically without a question. The account chosen here becomes the sender when contacts are later added to the outreach sequence.